**Q: My effort comparison came out split. Simple questions in our Claude support assistant pass at the lower level, but a handful of tricky ones flip to wrong. Am I stuck choosing one level for the whole conversation?**

You are not. A result like yours is a mixed curve, and it suits varying effort between user turns: keep routine turns at the lower setting and raise effort only for the turns that need it.

Use the per-message form of effort for this, which keeps the cached prefix. Changing the top-level effort mid-session invalidates the prompt cache. Check Anthropic's per-message effort documentation for where that form is accepted, when a change takes effect and how long it holds. The tasks that flipped in your comparison are the candidates for the higher setting. Validate the arrangement on your eval before relying on it.